A learning and development manager at a consultancy has been asked how widely other firms are teaching staff to use AI, and whether the teaching is limited to programmers.

UST offers a reference point. The UST case study on claude.com reported that the global digital transformation company was training 20,000 of its associates on Claude worldwide. The group spans four kinds of role: engineers, architects, consultants, and industry specialists. The training was described as under way, so the number counts people being trained and is not a count of completions.

A second effort ran alongside it. UST was building specialized teams to deploy Claude for its clients. This connects to UST's client work, since the company embeds Claude into systems it builds and runs, including UST CarePath, UST IntelliOps, and UST FinX.